Running Claude through Amazon Bedrock or through Claude Models on Google Cloud (Google managed) while having a Business Associate Agreement (BAA) with Anthropic rules out one option for now. On either platform, such an organization can't currently get the beta Zero Data Retention offering that writes encrypted safety data to a customer-owned bucket, known as Enterprise Frontier Safeguards (EFS).